Rosa, a platform engineer, is tired of enabling Claude's workflow orchestration by hand in Claude Code. Her plan is to write `ultracode` as the value of `effortLevel` in a settings file, or to export it in `CLAUDE_CODE_EFFORT_LEVEL`.

Neither works, because the persisted `effortLevel` setting and the `CLAUDE_CODE_EFFORT_LEVEL` environment variable don't accept `ultracode`. Ultracode, which has Claude orchestrate dynamic workflows for substantive tasks, is a Claude Code setting with its own key:

```json
{
  "ultracode": true
}
```

Rosa can put `"ultracode": true` in a settings file, pass it with the `--settings` flag, or send it in an Agent SDK control request. Ultracode remains unavailable when workflows are turned off or the model doesn't support `xhigh` effort.